**Q: `startup()` in the TypeScript Agent SDK: arguments, and how long does it wait?**

`startup()` pre-warms the Claude Code subprocess and takes one optional params object:

```typescript
function startup(params?: {
  options?: Options;
  initializeTimeoutMs?: number;
}): Promise<WarmQuery>;
```

`options` is identical to the `options` parameter of `query()`. `initializeTimeoutMs` caps, in milliseconds, how long the SDK waits for the subprocess to initialize, and its default is `60000`. When initialization isn't finished within the limit, the promise rejects with a timeout error.

One exception applies in v0.3.304 or later. If you leave `initializeTimeoutMs` unset, time spent running slow SessionStart and Setup command hooks is excluded from the 60-second default, up to 10 minutes in total. An explicit value is always the limit.